A school office administrator has just installed the Canva plugin for Claude and is looking at an empty message box, unsure how to phrase a first request or whether there are commands to learn.

Once the Canva plugin is installed, users just describe what they want in plain language. The plugin's listing supplies example prompts to try. "Check this Canva design against my brand kit" asks for a brand check, and "Edit the headline text in my Canva design" asks for a text change. "Give me feedback on this design's visual hierarchy" requests a design review. "Bulk create designs from this spreadsheet using my brand template" calls on the bulk-create skill, which requires a Canva Enterprise plan. The plugin itself requires connecting to the Canva MCP server.